The Claude Academy course "AI capabilities and limitations" first separates generative AI from classification and prediction AI, narrowing the word "AI" to large language models. It then explains two training stages, pretraining and fine-tuning, which turn a raw text predictor into a helpful assistant. The course teaches learners to recognize four behavioral fingerprints that this training leaves behind: sycophancy, verbosity, over-caution and loose confidence calibration.